**Checking a promised date against shop load**

Before a delivery date is committed to in a quote, it has to be compared with the work really loaded on the shop. The data for that comparison is a planning export, a CSV or XLSX file in the plant's Microsoft 365 folder that carries schedule and load. This check is a step in `quote-build`, the quoting skill of the Claude for Manufacturing plugin, which forbids Claude to quote a date without it.